A database administrator has a few sentences of SQL style rules for Claude and would rather keep them in the Terraform file itself than in separate documents on disk.

The inline example in the documentation for `anthropic_skill`, the Anthropic Terraform provider's (public beta) resource for a Claude skill, does this. `SKILL.md`, the file at the root of the skill's directory, is written as a heredoc (`<<-EOT`) in a `file` block's `content`. It opens with front matter between `---` lines holding `name` and `description`, and the instructions follow. Supporting files go in further `file` blocks under the same top-level directory.

```terraform
resource "anthropic_skill" "example_skill" {
  display_name = "House SQL style"

  file {
    path    = "sql-style/SKILL.md"
    content = <<-EOT
      ---
      name: sql-style
      description: Write SQL that follows the team's house style.
      ---

      Lowercase keywords, one clause per line, CTEs over nested subqueries.
    EOT
  }

  file {
    path    = "sql-style/conventions.md"
    content = "- lowercase keywords\n- one clause per line\n- prefer CTEs\n"
  }
}
```